**Deny rules that block a `/ship` or `/steward` watch**

A deny rule in Claude Code's settings forbids a command. When the forbidden command is one that a watch needs, such as `git push`, the watch doesn't start. A watch is Claude's ongoing work on a pull request, started after `/ship`'s review or by `/steward`. Claude's message names the command and the settings that hold the rule. Remove the rule in those settings only if whoever set it agrees. For a rule in managed settings, ask your administrator to change it.